For an agent in Claude Managed Agents to have an MCP (Model Context Protocol) server's tools, its `tools` array refers to the server by the name used in the `mcp_servers` declaration. Doing so leaves room for the built-in `agent_toolset_20260401` in the same array. In TypeScript, the referring entry has type `mcp_toolset` and carries the name in `mcp_server_name`.

```typescript
// inside the beta call client.beta.agents.create({ ... })
mcp_servers: [
  { type: "url", name: "my-tools", url: "https://my-mcp-server.example.com/sse" },
],
tools: [
  { type: "mcp_toolset", mcp_server_name: "my-tools" },
],
```